Marguerite configured automated pull request reviews for her company some time ago. She returns to adjust them and can't find the controls where she remembers them. A colleague she asked to help says he can't manage them either.

Code Review's settings moved to **Organization settings > Claude Ship**, at `https://claude.ai/admin-settings/claude-ship`. That page holds the settings for Claude Ship, the set of GitHub pull request agents on Team and Enterprise plans: Code Review, which is generally available, plus PR Steward and Claude Approvals, which are in public beta.

Using the page requires either an Owner role or the Claude Ship Admin permission, so the colleague needs one of the two. On the Enterprise plan, an Owner can give him the Claude Ship Admin permission to manage the agents.